A geospatial analytics team wants its own launcher to decide where each agent job runs. The developer does not want the process that watches the queue to execute the agent's commands itself, and needs it to hand over the job's details.

In self-hosted Claude Managed Agents (beta), the `ant` CLI command `ant beta:worker poll` claims work items from an environment's queue. Its `--on-work` flag names a script to call for each claimed work item instead of running tools in process:

```bash
ant beta:worker poll --on-work ./launch.sh
```

The script gets its information through two channels. Session details arrive as environment variables, and the work item itself arrives as JSON on standard input. Inside `launch.sh`, a line such as `work_item=$(cat)` captures that JSON for the team's launcher logic.